**How do we actually turn on centralized management for Claude, and who has to sign off?**

Setup is a proposal followed by approvals. An eligible admin of any organization under your parent organization goes to admin.claude.com and proposes the parent organization admins. Eligible admins of any remaining organizations then approve. The parent organization is the entity that represents your company across its Claude Enterprise and Claude Platform organizations. Eligibility was limited when the beta launched on November 5, 2026: Anthropic said that not every parent organization or organization was eligible yet, and it advised checking the setup guide before starting.